**Which rules decide when credentials collide?**

The ordinary MCP credential rules of Claude Managed Agents decide it, regardless of whether one of the credentials lets an agent act under its own identity. They address both shapes of collision: two entries for one server inside the same vault, and entries for that server in more than one vault. Nothing extra has to be learned for a `wag` credential, the type behind workload authorization grants (beta), since it receives no special handling in either case.